**Q: I figured a good supplier email needs a warm opening and a full explanation of why we're ordering. Is that what the Small Business plugin aims for?**

It aims for much less. The inventory-planner skill in Anthropic's Small Business plugin says a vendor email should be short, and it names four useful pieces of content: what is being ordered (or a reference to the attached purchase order), when the owner needs it and why if the timing is tight, any question about availability, a substitution or a price, and how the owner wants confirmation. The skill lists three things to avoid: apologizing for ordering, over-explaining, and any pleasantry the owner would not actually write. The email in its worked example runs three sentences.